In the Claude marketplace, the Verified developer tier marks plugins whose developers have had their identity verified by Anthropic. One plugin carrying that tier is filed under the Engineering and Code categories and adds educational insights about implementation choices and codebase patterns to Claude's responses. Its name is Explanatory Output Style, and it mimics the deprecated "Explanatory" output style.